Connectors link Claude Cowork to the systems where a person's work already lives. Examples include Slack, Salesforce, Microsoft 365, Jira and a company's internal tools. A connector supplies two things: the context Claude needs to understand a task, and the ability to act on it. Access runs in both directions once a connector is enabled, so Claude can read data and also write back, for instance by updating a ticket, drafting a reply, posting to a channel or saving a file.